**New to this. After a `/claude-api hillclimb` run, where do I look to see what happened on one particular eval case?**

Open `report.html`. The `/claude-api hillclimb` workflow tunes a Claude-powered app against an eval over several rounds, and when the loop ends it regenerates `report.html` one last time. That file is the artifact for per-case detail.

What you can reach from it depends on which builder produced it. The full builder gives you a viewer with transcripts, while the lite builder gives you trace files. The short text report delivered alongside it won't repeat this material; it sends you to `report.html` for transcripts or traces and for the case-level results.